**How to handle errors in the tres-asset-balance-validation skill**

The `tres-asset-balance-validation` skill, part of the TRES Finance plugin for Claude Code, checks TRES Finance balances against DeBank. It gives Claude a fixed response for each of several failures. They are grouped here by where the problem starts.

*When the DeBank API refuses a request.* On a `401` error, display "Invalid API key" in the artifact. On a `429` error, display "Rate limited — reload in 60s".

*When a TRES query fails or comes back empty.* The `internalAccount` query can time out on positions. In that case, switch to `getStatelessWalletsPositions` and run it per wallet, platform and application. Should that query return empty, confirm that the `application` parameter was provided, since the query returns empty without it.

*When a value has the wrong type.* TRES returns the `amount` field of a balance as a string rather than a number. Cast it with `float()` every time, before any arithmetic:

```python
tres_amount = float(balance['amount'])
price = debank_token['price']
tres_fiat = tres_amount * price
```

*When a wallet or position does not fit the comparison.* Three cases have three different responses:

1. A wallet that is not empty but gets an empty token list is flagged as suspicious.
2. A non-EVM wallet is skipped and listed in the report's "Skipped wallets" section. Only EVM-compatible wallets are supported, which the skill describes as a DeBank limitation.
3. A DeFi position whose position ID cannot be extracted is skipped, so that the run does not crash.